Two outside references are the wrong yardstick for the coding scores that Anthropic reports alongside Claude cost-per-task figures. One is the benchmark's public leaderboard. The other is the Claude Opus 5.5 system card, whose results were produced at the `max` effort level on another set of problems. The cost-and-score measurements cover only 482 problems, chosen to work with Anthropic's evaluation harness, and that group of 482 is Anthropic's subset of SWE-bench Pro.